The plugin-dev hook-development skill states that all Claude Code hooks matching an event run in parallel. It draws three design implications: hooks don't see each other's output, their ordering is non-deterministic, and each should be designed for independence rather than relying on execution order. In the skill's example, all three hooks under the `Write` matcher (the tool-name pattern) run in parallel:

```json
{
  "PreToolUse": [
    {
      "matcher": "Write",
      "hooks": [
        {"type": "command", "command": "check1.sh"},  // Parallel
        {"type": "command", "command": "check2.sh"},  // Parallel
        {"type": "prompt", "prompt": "Validate..."}   // Parallel
      ]
    }
  ]
}
```